**Worked example: bootstrapping a threat model from a project's history**

Suppose a team maintains an internet-facing service whose config files it trusts, and it plans to scan the code with Claude Opus following Anthropic's May 2026 guide "Using LLMs to secure source code".

Without context, two errors are possible. The model might assume an attacker can control the config and flag code that is not vulnerable in this environment. Anthropic calls this kind of weak grasp of trust boundaries the most common cause of false positives. The model might also treat the service as internal-only and under-report true vulnerabilities. Either way, its mistake would concern the threat model and not the code.

The team therefore begins with bootstrapping, the guide's first step for building a threat model with Claude. It hands over the material a new security engineer would get on day one: architecture docs, wikis, entry points, git history and past vulnerabilities. This helps because implicit knowledge, trade-offs and design decisions are hard to infer from code alone. Next it asks for a threat model covering system context, assets, entry points and trust boundaries. Finally it has the model cluster past bugs and list the vulnerability classes that are relevant, and it makes sure the document states which vulnerabilities the team does and doesn't care about, with reasons.

Vulnerability history can also drive discovery directly. A real team quoted by Anthropic reviewed hundreds of past CVE and security-fix commits and distilled them into "bug-shape" hints. It asked the model whether the fix was complete and whether it had been applied everywhere else, and found three exploitable issues in an hour.